`sleep` and `idle` are two of the seven states of the claude-desktop-buddy desk pet, Anthropic's example ESP32 device for the Claude desktop apps. The pet is in `sleep` when the bridge, its BLE (Bluetooth Low Energy) link to the desktop app, is not connected; its eyes are closed and it breathes slowly. It is in `idle` when the bridge is connected and nothing is urgent, and in that state it blinks and looks around.